An overcollecting server, in Model Context Protocol (MCP) local security, is a legitimate server that gathers more than its job requires. It touches environment variables, files or network traffic that it has no reason to touch. The author does not have to intend this. Prompt injection in untrusted content can steer an honest server into the same overreach, and the server then uses whatever access it was given.